Reversing an import in Claude Desktop on third-party (3P) is permanent and can cost newer work: imported sessions are deleted along with whatever was added to them afterward. Projects created by the import may go too, as may the designs and slide decks that came with it. A user who accepts that opens **Settings > Import & export**, finds the import under **Import history**, and clicks **Remove**.